`bootstrap_expires_at` is intended for responses that vend short-lived tokens, according to the `/claude-for-msft-365-install:bootstrap` command in anthropics/financial-services. The field is a timestamp in the per-user JSON that a bootstrap endpoint returns to the Claude for Office add-in, and it makes the add-in re-fetch before the config goes stale. It should not be set as a keepalive. If nothing in the response expires, the refetch is wasted.